Before letting his team's chat assistant read their code repository, a tech lead at a logistics startup wants to know how much harm a malicious message could do. He is running the Slack bridge for Claude Managed Agents from Anthropic's claude-quickstarts repository, where any Slack user's words become the agent's prompt and tools run without approval. Wrapping messages in `<slack_message>` tags only reduces the chance that injected instructions are obeyed.

The quickstart's setup guide, `skill.md`, gives three ways to cap the damage. First, keep secrets out of the sandbox. Second, scope any repo or MCP credentials he adds to only what a hostile message should be able to touch. Third, consider changing `environments/slack-assistant.yaml` to `limited` networking with an allowlist, because the sandbox otherwise has unrestricted egress.